A founder's finance lead is setting up slides for an investor meeting and wonders how large the title, subtitle and main text should be. The pitch-deck skill of the Pitch Agent plugin, in Anthropic's anthropics/financial-services repository, lists typical sizes in its `formatting-standards.md` reference. A slide title runs 40-48 pt in bold. A subtitle or definition line is 18-22 pt, also bold. Section headers are 14-16 pt in regular style, and body text and bullets are 12-14 pt regular. The reference presents these figures as typical ranges and says to adjust them based on template specifications. The finance lead starts inside these ranges and then changes any size for which the company template specifies something different.